The `configs` array (`Configs` in C# and Go) on a toolset entry in Claude Managed Agents, a beta feature, overrides the toolset's default permission policy for individual tools. A permission policy controls when an enabled tool runs. The array is part of the `tools` configuration passed when the agent is created. In this Python example, the agent toolset is allowed by default and only `bash` requires confirmation:

```python
tools = [
    {
        "type": "agent_toolset_20260401",
        "default_config": {
            "permission_policy": {"type": "always_allow"},
        },
        "configs": [
            {
                "name": "bash",
                "permission_policy": {"type": "always_ask"},
            },
        ],
    },
]
```